**Q: Our programmatic tool calling workflow runs on Claude Mythos 5.1 via the Claude API. We're moving to Claude Platform on AWS, and model support is the same on every platform, right?**

Not for Mythos. Claude Platform on AWS lists no Claude Mythos model for programmatic tool calling, the Messages API feature where Claude's code calls your tools from the code execution container.

Claude Mythos 5.2, Claude Mythos 5.1 and Claude Mythos 5 support the feature on three platforms: the Claude API, Claude Models on Google Cloud (Anthropic managed), and Microsoft Foundry (hosted on Anthropic). To keep Mythos 5.1, run the workflow on one of those. To move to Claude Platform on AWS, pick a model listed there, such as Claude Fable 5.2 or Claude Opus 5.6.